**`ZoomCCInterface`**

`ZoomCCInterface` is the SDK manager in the Zoom Contact Center SDK for Android. The `contact-center/android` skill of the partner-built Zoom plugin, kept in Anthropic's anthropics/knowledge-work-plugins repository, gives it that role in its summary of the SDK surface, where it appears first, ahead of the channel services for chat, video, ZVA and scheduled callback.

```
ZoomCCInterface
```